**How do I get the connector token for a tunnel through the Claude API?**

*I have a tunnel, and I need the token that actually runs it. Which call hands it over?*

Use the Reveal Tunnel Token endpoint of the Claude API's Tunnels API: `POST /v1/tunnels/{tunnel_id}/reveal_token`. Put the tunnel's ID (`tnl_...`) in the path, and the response returns the tunnel's connector token in the `tunnel_token` field. That token is what runs the tunnel, so treat it as a credential. The Tunnels API is in research preview, which means your request needs the `anthropic-beta: mcp-tunnels-2026-06-22` header, and the API may change without a deprecation period.